Reading marketplace validation output in Claude Code starts with the entry index. Both `plugins.1.source` and `plugins[1].source` point to the `source` of the plugin entry at index 1 in `marketplace.json`. A prefix like `plugins[2] plugin.json →` tells you to look in the files of the plugin at index 2. A warning that brings up Claude Desktop is flagging a name which that app rejects. All of these messages come from `claude plugin validate <path>`.